**Curious what kind of coding task makes Claude Sonnet 5.5 call in a Claude Opus 5.5 advisor. Has anyone seen it happen?**

Anthropic saw it at `xhigh` effort, on long attempts. Its consult check of September 24, 2026, gave Claude Sonnet 5.5 a Claude Opus 5.5 advisor (a second model it can consult through the advisor tool) and ran one attempt on each of 20 SWE-bench Pro problems. At `xhigh`, Claude Sonnet 5.5 consulted on 3 of the 20 without the advisor tool's suggested system prompt for coding tasks, and on 4 of the 20 with that prompt. Every consultation came on its attempts with the most turns. At its default effort, `high`, it consulted on none of the 20 problems, with or without the prompt.